Claude Opus 5.6, the Claude Fable models and the Claude Mythos models appear in Microsoft Foundry's availability for classifier refusals only under the option hosted on Anthropic. The other option has a shorter Messages API list: Claude Haiku 5.5, Claude Sonnet 5.5, Claude Sonnet 5.6, Claude Opus 5 and Claude Opus 5.5 can return `stop_reason` set to `refusal` after a safety check declines a request. That five-model list belongs to Microsoft Foundry (hosted on Azure).